**Mapping a claimed work item to sandbox variables in Python**

A per-session sandbox in self-hosted Claude Managed Agents (beta) learns which session to serve from its environment. When the Python SDK's `work.poller()` returns a claimed item named `work`, three of its values become variables:

```python
env = os.environ | {
    "ANTHROPIC_WORK_ID": work.id,
    "ANTHROPIC_SESSION_ID": work.data.id,
    "ANTHROPIC_WORK_SECRET": work.secret or "",
}
```

The session ID is `work.data.id`, while `work.id` identifies the work item, and a missing secret becomes an empty string. Two more variables come from the host: `ANTHROPIC_ENVIRONMENT_ID`, and `ANTHROPIC_BASE_URL` if the host has it set. Each name goes to `docker run --rm --detach` with `-e`, or to a launcher of your own.